**Do Go and Python pick credentials differently for EFS storage calls?**

Q: We have tooling in Go and Python, and both run in containers that already define `ANTHROPIC_API_KEY`. For Enterprise Frontier Safeguards customer-owned storage setup, which credential will each SDK use?

A: They behave the same way. The Python, TypeScript, C#, Go, Java, PHP, Ruby, and Rust SDKs all send the API key when `ANTHROPIC_API_KEY` and `ANTHROPIC_AUTH_TOKEN` are both present. Admin API requests for Enterprise Frontier Safeguards (EFS, in beta) customer-owned storage need an access token with the `org:admin` scope, owned by an account with the admin role. In each container, set `ANTHROPIC_AUTH_TOKEN` to that token and remove the API key:

```bash
export ANTHROPIC_AUTH_TOKEN="<your org:admin access token>"
unset ANTHROPIC_API_KEY
```

A 401 error is your cue to get a new token, since it's short-lived.